`#if NET` and `#if !NET` are the convention in the Anthropic C# SDK (anthropics/anthropic-sdk-csharp) for splitting code by target framework (TFM), since the libraries build for both modern .NET and `netstandard2.0`. The directive wraps just the fragment that differs:

```csharp
#if NET
// only the fragment that differs
#endif
```

CLAUDE.md warns that the `*_OR_GREATER` symbols are easy to misjudge and tells contributors to check which targets define a symbol before relying on one.